An architecture firm's platform engineer already manages encryption keys in Azure Key Vault and in AWS. She wants to use one of the firm's own keys with the Claude workspace behind its project-search tool, which runs on Claude Platform on AWS.

The feature is customer-managed encryption keys (CMEK), and on this platform it accepts AWS KMS keys only. Azure Key Vault and Google Cloud KMS keys cannot be registered, so the Azure key is out. The AWS KMS key she picks must meet three conditions:

1. It is a single-region key.
2. It lives in the same AWS account and region as the workspace it is attached to.
3. Its key policy grants access to this service principal:

```text
aws-external-anthropic.amazonaws.com
```

She can then register the key and attach it to the workspace in the Claude Console.